A product manager will explain an unreleased feature to a partner over a video call. He wonders whether things said aloud are protected by the NDA, or only documents stamped as secret.

His question turns on the definition of Confidential Information, one of the categories in the nda-review skill of Anthropic's commercial-legal plugin (anthropics/claude-for-legal). The skill has Claude check three things. Scope is whether the NDA covers marked information only or everything disclosed. Marking requirements are the rules for labelling material. Oral-disclosure confirmation windows are the periods for confirming what was disclosed orally.

The skill sets no threshold of its own for these. Each is measured against the team's position in `~/.claude/plugins/config/claude-for-legal/commercial-legal/CLAUDE.md`. If the playbook is silent on any of the three, Claude is told to ask.